**Bottom and right padding to multiples of 28 in Claude**

Padding to a multiple of 28 pixels is applied by Claude to every image it receives through the Claude API, after any resizing and also when no resizing was needed. Extra pixels go on the bottom and right edges only. A scan that a standard-tier model resized to 924×1307 grows to 924×1316, with the width unchanged because 924 is already 33 × 28. Claude perceives the padded result, but the added strip is empty, and all content stays within the 924×1307 region.